**GoodMem: Memory Infrastructure for AI Agents**

GoodMem is a plugin in the Claude plugin marketplace that provides memory infrastructure for AI agents. It lets an agent store information, retrieve it, and run semantic search over vector embeddings. A vector embedding is a list of numbers that represents the meaning of a piece of content, and semantic search finds stored items by that meaning rather than by exact wording. The plugin's Python SDK and MCP (Model Context Protocol) tools manage embedders, spaces and memories through natural language.

**The tools.** GoodMem exposes 41 MCP tools, organized into 10 functional namespaces. Together they cover embedder management, memory spaces, semantic retrieval, registration of LLMs and rerankers, OCR (optical character recognition) and administration.

**The models.** Three kinds of model appear in GoodMem's built-in registry. An embedder turns content into vector embeddings, an LLM (large language model) generates text, and a reranker reorders search results by relevance. The registry holds 79 models:

| Kind of model | Count |
|---|---|
| Embedders | 29 |
| LLMs | 34 |
| Rerankers | 16 |
| Total | 79 |

Given a model identifier, the registry automatically infers the provider type, the endpoint and the dimensionality, meaning the length of the embedding vector. According to the GoodMem listing, this inference reduces manual setup.

**The providers.** For embeddings, language models and rerankers, the providers that GoodMem supports include OpenAI, Cohere, Voyage, Google, Jina, Anthropic and Mistral.